For a newsletter piece on how AI assistants reached different regions, a freelance writer named Sofie needs to settle one detail. Her cousin in Toronto insists that Canadians had Anthropic's chat site and iPhone app before Sofie could use them in Europe.

The products in question are Claude.ai and the Claude iOS app. According to the evaluation data in the Claude Cookbook guide "Retrieval augmented generation" (July 2, 2024), Anthropic launched both in Europe first, in May 2024. The launch in Canada followed in June 2024.

So the cousin has the order reversed. Sofie can write that Claude.ai and the Claude iOS app came to Europe in May 2024 and to Canada the month after.